Screen share in the Zoom Video SDK for Web is handled differently from video: it uses its own canvas or container, separate from the one used for video. The screen share guide in the Zoom plugin of the anthropics/knowledge-work-plugins repository states this point, and its examples follow it by giving the share dedicated page elements, such as a canvas with the ID `share-view-canvas` for canvas-based viewing.

```javascript
const receiveCanvas = document.getElementById('share-view-canvas');
await stream.startShareView(receiveCanvas, userId);
```